Can you call the Messages API and read the response it returns? If so, you do not need to take another course before studying evals, the tests on your own cases that give a number to decide from. If not, Claude Platform 101 is the course to take first, and after it you can move on to Claude Academy's "Introduction to Evals."